**Q: Our team is comfortable writing JSON tool schemas manually. What do we gain by moving to the MCP Python SDK's function style, and does Claude end up with less information?**

Your tools become more maintainable and easier to test, because each one is a straightforward Python function definition rather than a complex hand-written schema. Claude still gets all the metadata it needs to use them effectively, since the SDK generates the complete tool schema for you.

In version 1 of the SDK (`"mcp[cli]<2"`), the `@mcp.tool` decorator carries the tool's name and description and registers it automatically. Pydantic `Field` descriptions help Claude understand each parameter, type hints provide automatic parameter validation, and errors are raised as ordinary Python exceptions such as `ValueError`.